**Glossary: session resource terms for Claude Managed Agents in the Anthropic Java SDK (beta)**

**Resource.** Something attached to a Managed Agents session, such as a file or a GitHub repository. Resources are handled through `client.beta().sessions().resources()`.

**`BetaManagedAgentsFileResourceParams`.** The class, in package `com.anthropic.models.beta.sessions`, that describes a file to attach. It serves in two places. During session creation it is handed directly to `.addResource(...)`. For a session that is already open, it is nested inside `ResourceAddParams.builder().betaManagedAgentsFileResourceParams(...)`.

**File ID.** The value of `file.id()` from an upload. It goes into `.fileId(...)` when the file is attached.

**Resource ID.** The value of `resource.id()` returned by `resources().add(...)`, for example `"sesrsc_01ABC..."`. Detaching uses this ID and not the file ID.

**First argument.** The three resource methods do not all begin the same way. `add` and `list` lead with the session ID. `delete` leads with the resource ID and receives the session ID inside its params:

```java
client.beta().sessions().resources().delete(resource.id(), ResourceDeleteParams.builder()
    .sessionId(session.id())
    .build());
```

**Discriminated union.** A value that is one of several variants and must be tested before it is read. Entries in a resource listing work this way: `isFile()` pairs with `asFile()`, and `isGitHubRepository()` pairs with `asGitHubRepository()`. Both variants offer `id()` and `_type()`.

```java
for (var entry : client.beta().sessions().resources().list(session.id()).data()) {
    if (entry.isFile()) {
        System.out.println(entry.asFile().id() + " " + entry.asFile()._type());
    } else if (entry.isGitHubRepository()) {
        var repo = entry.asGitHubRepository();
        System.out.println(repo.id() + " " + repo._type());
    }
}
```